Details that a platform states about the entity behind a user profile (its record of an end customer in the Claude API) are the platform's own statements, unverified by Anthropic. A field that the platform has not yet filled in is not left out: it still appears, with the value `null`. The beta User Profiles API keeps these platform-stated details in the object called `BetaUserProfileExternalUserDetails`.